**The pointer pitfall in search result formatting (Claude API)**

The pointer pitfall is the mistake of swapping a repeated passage in a search result for a stub like "already shown above". It looks like a token saving, but the model may respond by running the search again or by dropping facts it needed. The recommended format for a Claude API search tool avoids stubs altogether: the passage is printed once, tagged with the queries that returned it, and keeps the label used to cite it.